The `flow.json` file that the Clinical Trial Forecast skill's `sim_finalize` prompt (anthropics/life-sciences) asks Claude to write must cover the whole simulation chain. It opens with the epistemic draws: the phase 2 estimate and its sampling error, winner's-curse/shrinkage, phase 2→3 retention/attenuation, control-arm rate, co-primary translation and correlation, between-trial shock, and population/regimen penalties. Next come the trial realisation (arm sizes, responders, dropout/imputation, co-primary joint draw), the analysis (test, alpha, multiplicity, success rule), program-level combination, operational failure modes and the outputs.